**Resumable Messages: the model list, smallest family first**

Resumable Messages, a Claude Platform beta that resumes a turn with a token, supports these model IDs:

- Haiku: `claude-haiku-5-5`
- Sonnet: `claude-sonnet-5`, `claude-sonnet-5-5`, `claude-sonnet-5-6`
- Fable: `claude-fable-5`, `claude-fable-5-1`, `claude-fable-5-2`
- Mythos: `claude-mythos-5`, `claude-mythos-5-1`, `claude-mythos-5-2`
- Opus: `claude-opus-4-8`, `claude-opus-5`, `claude-opus-5-5`, `claude-opus-5-6`

That makes 14 models in five families, under the beta header `resumption-2026-10-08`.